**Q: Entra SSO consent for the Claude Office add-in: once per tenant, not per user. Right?**

Correct. When the add-in's manifest has `entra_sso=1`, Azure admin consent is a single action for the whole tenant. A Global Admin opens the consent URL that `/claude-for-msft-365-install:consent` provides and clicks Accept, and that completes it. The timing matters, though. Until the Global Admin has accepted, NAA sign-in inside the Claude Office add-in fails, and it fails for every user in the tenant rather than for a few accounts. If nobody at all can sign in after a deployment with Entra SSO turned on, missing admin consent is one thing to check.